Twenty turns in, a product needs Claude Fable 5.2 to follow a rule that the original system prompt never stated. Rewriting that prompt risks a 400 error from the prefix check when the stored conversation resumes, so the rule should be added at the end instead. It can go into the latest turn. Or it can be appended to the conversation as a system message, provided the feature for that, mid-conversation system messages, is available where the product runs.